Lena posts in her team channel, "I migrated the payments service with Claude," and later, "Claude saved me a lot of time this sprint." Both get a thumbs-up, and nobody changes how they work.

The Claude Code champion kit classes those lines as status updates, which are less useful than techniques. The most useful posts describe something a colleague can reuse tomorrow rather than an outcome already complete, because techniques compound as they spread through a team and status updates do not. Lena should say how she did the work in Claude Code. One example of a post worth sharing reads: "Running `/init` generates a `CLAUDE.md` from the repository so the assistant stops re-asking about our conventions." A teammate reading that has a specific command to try on their own project.